**Time limit, output format, and path for an MCP header script**

Ten seconds is how long Claude Code waits for the shell command that produces dynamic headers for an MCP (Model Context Protocol) server before giving up. What the command prints to stdout has to be a JSON object whose key-value pairs are strings, as this one produces:

```bash
echo '{"Authorization": "Bearer '"$(get-token)"'"}'
```

Because the directory it runs in varies with where the server was configured, a script should be given as an absolute path or be on `PATH`. These rules apply to the command set in `headersHelper`.